Conditional updates, those that carry the `version` field, are the recommended default for interactive callers of Claude Managed Agents (beta). Unconditional updates omit `version` and suit a declarative apply loop that owns the agent, for instance a CI job syncing checked-in agent definitions. The unconditional form has a cost: when concurrent requests write the same field or `metadata` key, the later value stays and neither caller sees an error. A request can also fail with a 429 error when too many writes hit the agent at once.